**Q: Say my company self-hosts Claude Code and I kick off a task from my phone on the train. Where does the work actually happen?**

It happens inside your company's network. With Claude Code self-hosted environments, which Anthropic announced in public beta on August 6, 2026, a session can be started from the web, mobile, desktop or a routine. Whichever of those four starting points you use, the session runs on your organization's own infrastructure, next to its internal services, toolchains and security controls, instead of on Anthropic-hosted infrastructure. In your case the phone is where the session begins, and the organization's network is where it runs.